**Settings > Desktop app** in Claude Desktop on Mac is where quick entry shortcuts are managed and customized. Quick entry is the feature that opens Claude from any app, and its two shortcuts are the quick access shortcut and the voice shortcut. In the older Settings layout, the same controls are at **Settings > System**, under **This computer**.